**Reaching the comment control on a Claude deck or design without a mouse**

Suppose you are working inside a Claude Slides deck or a Claude Design design and want to leave feedback by keyboard. Step outward with Escape until keyboard focus is on the artifact panel beside your conversation. Then Tab along the panel's header buttons. In Safari, use Option+Tab if Tab skips buttons. You are looking for an icon whose label reports the number of open comments when there are any, for example "3 open comments." That icon is the "Comment" button. Claude Docs uses a separate comment shortcut.